**Q: If I turn off code execution for Claude for Excel, doesn't it lose the ability to edit the spreadsheet? I assumed that was all the same code.**

They are separate. In the Claude for M365 add-ins, the `code_execution` slug of the `disabled_features` key removes server-side code execution, where Claude runs Python in a sandbox outside the user's device. The code that Claude runs inside the add-in to read and edit the open document is unaffected, so workbook editing continues.

Attachments are handled differently once the slug is set: attached files stay in the add-in, which reads them there. Web search is not touched, since it has its own slug, `web_search`. To block attachments altogether, use `file.upload`.